`skill/templates/PLAN.md` in Anthropic's single-agent-loop-kit GitHub repository is a fill-in template titled "Single loop plan". It tracks the move from a multi-agent system, meaning a router or orchestrator in front of specialist subagents, toward one agent loop. A header records the audit date and the repo and commit, or "not a git repo". Eight sections follow: Status, Verdicts, Prompt notes, Evals, Worklist, Changes, Open questions for owners, and "Left as it is, and why". The kit is a reference implementation that is not maintained.